Administrative access in a Claude Enterprise custom role is decided area by area, never page by page, so you can't open one setting inside an area while locking another. If a member shouldn't see an area in organization settings at all, choose "No access." Someone who should look without changing anything gets "Can view," although for Analytics that level is not read-only. For a member who needs to read and make changes, pick "Can manage," which also covers viewing. These choices are made on the role's Permissions tab.